# Two credentials, two scopes: keys in self-hosted Managed Agents sandboxes

A self-hosted Claude Managed Agents deployment that gives each session its own container handles two credentials, and they differ in reach.

The **environment key**, `ANTHROPIC_ENVIRONMENT_KEY`, is generated in the Console on the environment's page. The orchestrator uses it to poll the work queue. It opens every session in the environment, so it must not be passed into a per-session container.

The **work secret** arrives on each claimed work item as `work.secret` and is injected as `ANTHROPIC_WORK_SECRET`. It is scoped to one session, and the worker inside the container authenticates with it, including when it accesses memory stores. Two rules apply: it goes only to the sandbox serving that session, and it is never written to a log.

A worker can operate on the secret with no environment key from these versions onward:

| Tool | Minimum version |
|---|---|
| `ant` CLI | 1.32.0 |
| Python SDK | 1.5.0 |
| TypeScript SDK | 0.125.0 |
| Go SDK | 1.72.0 |

An error from the in-container worker that asks for the environment key is therefore a prompt to check two things: the installed version, and whether the secret arrived. Supplying the key would hand that container access to all other sessions.

The secret is easy to miss when the CLI does the polling. `ant beta:worker poll --on-work` spawns your script for a work item but leaves `ANTHROPIC_WORK_SECRET` unset. The value is in the work-item JSON on the script's standard input:

```bash
secret=$(jq -r '.secret // empty')
```

The script then passes that value into the session's sandbox as `ANTHROPIC_WORK_SECRET`, without echoing it.